**Q: A colleague told me the `creating-financial-models` skill is only for valuing ordinary companies, so it's no use for buyouts or real estate. True?**

Your colleague is mistaken. This custom skill in Anthropic's claude-cookbooks repository supports four model types. Corporate valuation covers mature companies with stable cash flows, growth companies with J-curve projections and turnaround situations. Project finance covers infrastructure projects, real estate developments and energy projects. M&A (mergers and acquisitions) analysis includes acquisition valuations, synergy modeling and accretion/dilution analysis. LBO models handle leveraged buyout analysis, debt capacity assessment, and returns analysis using IRR (internal rate of return) and MOIC (multiple on invested capital). Buyouts therefore fall under LBO models, and real estate falls under project finance.